**Checking what a Managed Agents thread consumed**

Token counts, cost and web tool activity are given for each thread in the example response of List Session Threads (`GET /v1/sessions/{session_id}/threads`, Claude API beta). Tokens appear as `input_tokens`, `output_tokens`, `cache_read_input_tokens` and `cache_creation`, which splits into `ephemeral_1h_input_tokens` and `ephemeral_5m_input_tokens`. Cost appears as `list_cost`, with a string `amount` and a `currency` such as `USD`. `server_tool_use` counts `web_fetch_requests` and `web_search_requests`. These fields, together with `active_seconds`, make up the thread's `usage` object.